**Q: In the Ruby MCP tutorial client, is it my client code that matches the user's question to a tool? I assumed I'd have to write that routing logic myself.**

You don't write any routing, because Claude makes that choice. When a query is submitted to the Ruby client from the Model Context Protocol (MCP) "Build an MCP client" tutorial, the client fetches the list of available tools from the MCP server. It then sends your query to Claude together with the descriptions of those tools, each mapped to Anthropic's tool format with `name`, `description` and `input_schema`.

Claude decides which tools to use, if any. It can also answer without requesting a tool at all. The client's job is to supply the tool list with the query and to execute whatever calls Claude asks for.